**Q: I'm new to this plugin. When Claude for Manufacturing models a part from a drawing, what modeling tools does it have, and how does it check the result?**

The CAD adapter lists six create-from-scratch operations for step 7 of `rfq-to-quote`: create sketch, extrude, hole/cut, fillet, chamfer and read back. Sketch dimensions come from the drawing, each with its view and zone. Holes and cuts can be through, blind or counterbored.

Checks are attached to several operations. After a fillet, edges are read back to confirm the right ones took the radius. A "break all edges" note becomes a chamfer set, cited to that note. The read-back operation returns bodies, bounding box and volume, which are checked against a hand calculation from the drawing.